One employee in QuickBooks Payroll may show a long list of pay rates, and most of them may have zero hours attached. Seeing a rate on the record therefore does not show that any time was worked at it. To handle this, Claude checks the hours against a rate whenever it reads one. The observation and the instruction both belong to the payroll-prep skill, which Anthropic includes in its small-business plugin to get payroll ready for an owner's approval.